**I'm new to this. Can people in my Telegram group get the Claude Code bot's attention by typing "hey claude" instead of @-ing it?**

Yes, through `mentionPatterns` in the Telegram plugin's `~/.claude/channels/telegram/access.json`. It is an array of regular expressions, and a message matching any of them counts as a mention of the bot. Matching is case-insensitive, so this pattern catches messages beginning with "hey claude" or "Hey Claude":

```jsonc
"mentionPatterns": ["^hey claude\\b"]
```

In groups with `requireMention: true`, a pattern match is one of three triggers, alongside a structured `@botusername` mention and a reply to one of the bot's messages. Be aware that Telegram's default privacy mode delivers only @mentions and replies from groups. It is turned off by sending `/setprivacy` to @BotFather.